Before installing anything new, an engineering manager writes a short inventory of what it brings along. A colleague has proposed a tool that assigns models to helper agents, and she wants to know whether model selection is all it does.

The tool is Abo Fles, a plugin in the Claude marketplace on claude.com, and model selection is only part of it. Beyond picking the Claude model and effort for every subagent, its listing says the plugin includes four further things: specialist reviewers, a question judge, a git guard and a work memo. The reviewers appear among its agents under names such as `abofles-cleancoder` and `abofles-data`, and the memo is one of the inputs that the `/guide` command draws on. Her inventory for Abo Fles therefore lists those four items next to model and effort selection.